**Q: I typed `/clear` in Claude Code by accident. Is my whole conversation deleted?**

It isn't. `/clear` starts you fresh with an empty context, meaning the earlier conversation is no longer in the context window, but Claude Code saves the previous session.

You have two ways back. Run `/resume` to open the session picker, highlight the earlier session, and press `Enter`. Alternatively, choose the previous-session entry in the rewind menu. That second route applies only within the same Claude Code process in which you ran `/clear`, so after exiting, resume the session instead, for example with `claude --resume` from your shell.